**The Privacy & Data Protection Practice Profile**

The Privacy Counsel Plugin (`privacy-legal`) in Anthropic's `claude-for-legal` GitHub repository keeps what it learns about a privacy team in one file. Its `cold-start-interview` skill carries a template titled "Privacy & Data Protection Practice Profile", fills it in, and writes the result to:

```
~/.claude/plugins/config/claude-for-legal/privacy-legal/CLAUDE.md
```

A user may edit that file by hand or rebuild it with `/privacy-legal:cold-start-interview --redo`.

Ten headings organize the template: Who we are, Who's using this, Available integrations, DPA playbook, Privacy policy commitments, PIA house style, DSAR process, Escalation, Seed documents, and Outputs. DPA stands for data processing agreement, PIA for privacy impact assessment, and DSAR for data subject access request.

The first two headings establish identity. "Who we are" describes the organization: its company type, whether it acts primarily as a controller, a processor or both, where its data lives, and how many people are on the privacy team. It names the data protection officer (DPO) or states "no formal DPO", gives the escalation contact, and lists open regulatory matters. It also holds the regulatory footprint, with GDPR, CCPA and HIPAA given as examples, and the template's instruction there is to "only list what applies".

"Who's using this" describes the individual at the keyboard. The role takes one of three values: lawyer / legal professional, non-lawyer with attorney access, or non-lawyer without attorney access. When the user is a non-lawyer, an attorney contact is filled in as well.